# Memo to Product Leadership: What "Legacy" Means for Our Claude Fable 5.1 Roadmap

**Question raised:** do we have to stop using Claude Fable 5.1 now that it is labeled legacy?

**Short answer:** no, but we should schedule an evaluation of its successor.

**Where the model stands.** The lifecycle status of Claude Fable 5.1 reads "Active (legacy)". It came out on September 1, 2026, and requests to it still work. A newer model, Claude Fable 5.2, is now the current member of the Fable family, and Anthropic's advice to Fable 5.1 users is to consider migrating to it.

**How long we have.** Retirement will come no sooner than September 1, 2027. That date is an earliest possible point and not an announced shutdown day, so our plan should treat it as the end of the period we can count on.

**Why move earlier.** Price is the clearest reason. Per million tokens, Claude Fable 5.2 charges $8 for input and $40 for output, against $10 and $50 on Fable 5.1, which is 20% less on both sides. The headline specifications match: a 1M-token context window, 128K maximum output, adaptive thinking that is always on (the model chooses how much to think), a default effort of `high`, and a June 2026 knowledge cutoff.

**What about Claude Mythos 5.1?** It is not a cheaper or larger alternative. Its capabilities, specifications and pricing are those of Fable 5.1. Availability is restricted to organizations verified through Anthropic's verification programs, the Cyber Verification Program being one. An organization that wants it applies to the program that covers its use case, or asks its Anthropic, AWS, or Google Cloud account team.

**Proposed action:** test Claude Fable 5.2 on our workloads and choose a migration date ahead of September 1, 2027.